**Can I add a localhost callback to our live Sign in with Claude app for debugging, and clean out old callbacks, without triggering a review?**

Yes. On a live Sign in with Claude OAuth app (beta), adding a redirect URI (the address the browser returns to after sign-in) on `localhost`, `127.0.0.1`, or `[::1]` starts no review, and nothing has to be on a proven domain for it. Removing redirect URIs or reordering them gets the same treatment: no proof and no review. One condition differs if a review is already running. During a review, any redirect URI change needs the homepage on a proven domain, which is one you verified through a DNS TXT record.